A contractor maintains fabric-inspection assistants for two unrelated textile mills and sends both the same link for applying to an Anthropic program. It suits only one, because the way into the Enterprise Frontier Safeguards (EFS, in beta) application depends on the platform.

The mill on Claude Platform opens https://portal.anthropic.com/programs/efs-application, signs in with its Claude Console account and selects the organization that applies. Anyone creating an account there picks **Company or organization**.

The mill on Claude Models on Google Cloud (Anthropic managed) can sign in to the portal only from the Console. On the Grants or Programs page, https://platform.claude.com/settings/grants, it clicks **Open Verification Portal**, signs in and clicks **Apply** on the **Enterprise Frontier Safeguards** card. Claude Platform on AWS works the same way.

Both mills then click **Start application** and follow the prompts.